An observability engineer, Dmitri, is building a dashboard from the logs that Claude Code sends to his company's OpenTelemetry collector. His filter `event.name` equal to `claude_code.hook_registered` returns no rows, although records are arriving.

The prefix is the problem. A record's body holds the event's full name, such as `claude_code.hook_registered`. The `event.name` attribute holds the same name without `claude_code.`, so Dmitri filters on `hook_registered`.

For grouping, each record has `session.id`, `process.owner` and, unless **End-user attribution** is off, `enduser.id`. The record's resource carries `host.name` and the Claude Code version as `service.version`. The computer's name is included when the JSON on the Enterprise Admin Console's **Claude Code** page sets `OTEL_RESOURCE_INCLUDE_HOST` to `"1"` under `env`. Versions before 2.1.336 leave out `host.name`.